# Regular tokens versus DeFi positions in tres-asset-balance-validation

The `tres-asset-balance-validation` skill, from the TRES Finance plugin for Claude Code, checks two kinds of holdings against DeBank. Each has its own endpoint and its own matching rules, and both endpoints are fetched via bash for every EVM wallet.

| | Regular tokens | DeFi positions |
|---|---|---|
| DeBank endpoint | `https://pro-openapi.debank.com/v1/user/all_token_list` | `https://pro-openapi.debank.com/v1/user/all_complex_protocol_list` |
| Returns | Token balances on all chains, with no `chain_id` needed | LP, staking and lending positions with underlying token amounts |
| Matched on | Contract plus chain, then symbol plus chain, then symbol alone | Protocol name and token symbol overlap |

**Regular tokens** follow a ranked order that tries the most specific tier first. At the top is the most precise test, in which the lowercase TRES `asset.contract.identifier` is set against the lowercase DeBank token `id` on the same chain.

**Positions** need unpacking before any comparison. For every protocol, the skill walks the `portfolio_item_list`, taking supply tokens from `asset_token_list` and rewards from `reward_token_list`. Each position is labelled with the protocol's `name` and the item's `name`, for example "Lending" or "Liquidity Pool". DeBank positions are then paired with TRES positions using the first word of the protocol name, without regard to case, and the overlap of token symbols between children (a position's underlying tokens).

A position token has two possible outcomes. If TRES holds data for it, the skill compares amounts, calculates a delta % and assigns match, minor or major status. If TRES holds no data, the token is given `position` status and a purple badge.